For a demo on Friday, a newsletter startup's developer wants an impressive page of subscriber statistics. She types four words to Claude and hopes that it will guess how ambitious the page should be.

Anthropic's prompting best practices, which apply to current Claude models, use this very request as an example. The less effective prompt is:

```text
Create an analytics dashboard
```

The more effective prompt is:

```text
Create an analytics dashboard. Include as many relevant features and interactions as possible. Go beyond the basics to create a fully-featured implementation.
```

The task is identical in both, but the second version spells out the ambition. When a developer wants Claude to do more than the task strictly requires, the prompt should request it explicitly. Relying on Claude to infer it from a short, vague request is the weaker approach.